Months after a design campaign, a lab manager is archiving results and asks which folders can be thrown away. One of them holds only scripts and logs. Anthropic's Binder Gauntlet guide says to keep it with the outputs.

That folder is `jobs/`. It contains every script Claude wrote for a GPU step during the binder design run, each with its log. When the run used a Kubernetes cluster, it also contains the manifest Claude applied. Together with the session transcript, these files record what ran, which is the reason for keeping them beside `designs.csv`, `report.md` and the dossier. The design brief requests the folder directly, telling Claude to "keep every script you write under jobs/ with its log".